**My plugin delete timed out, I retried, and now I get 404. Did it fail?**

Most likely the first attempt worked. In the Claude Enterprise Plugins API, repeating a request that deletes a plugin or removes an installation setting (a rule for who can use a plugin) returns `404` if the first request succeeded. That applies to these endpoints:

```
DELETE /v1/organizations/plugins/{plugin_id}
DELETE /v1/organizations/plugins/{plugin_id}/installation_settings/{target}
```

When you retry after a `500`, a `503`, or a lost response, treat the `404` as success if the IDs in the request are right. Confirm them, because `404` also means a resource was not found, which a mistyped ID could cause.